**We stage draft contracts in Claude's Files API from a Go worker. Can I upload them now and attach an expiry later, once we know how long review takes?**

No. The expiry is chosen at upload time and can't be changed afterward. In the Claude API Go SDK (1.65.0 or later, through `client.Files` with no beta header), you set `ExpiresInSeconds` in `anthropic.FileUploadParams` and wrap the number with `anthropic.Int`:

```go
temporary, err := client.Files.Upload(ctx, anthropic.FileUploadParams{
    File:             anthropic.File(report, "report.pdf", "application/pdf"),
    ExpiresInSeconds: anthropic.Int(86400),
})
```

Here `report` is an opened file, and 86400 seconds is one day. Pick a value that covers the whole review, between 3,600 and 7,776,000 seconds. Keep in mind that expiry is not a guaranteed-deletion control.